Code that an agent generates needs somewhere to run. With a hand-written loop on the Messages API, providing that place is the developer's task. Migrating removes the provisioning step: bash commands, file operations and code execution are all handled by the session sandbox, which is part of the Claude Managed Agents beta.